**Case study: a short Python diff and a longer feature audit**

A developer moves a document assistant from Claude Models on Google Cloud (Anthropic managed) to Claude Models on Google Cloud (Google managed). The client change is small:

```python
# Removed
from anthropic import AnthropicGoogleCloud

client = AnthropicGoogleCloud()
```

```python
# Added
from anthropic import AnthropicVertex

project_id = "MY_PROJECT_ID"
region = "global"

client = AnthropicVertex(project_id=project_id, region=region)
```

`AnthropicVertex` receives the project ID and a region at creation, and `"global"` selects the global endpoint. Messages API calls through the client stay unchanged, apart from the IDs of models earlier than Claude 4.6 and any unsupported features. The assistant uses `claude-sonnet-4-6`, so the ID rule does not apply to it.

Most of the work is the feature audit. The developer searches the repository against each category that the Google-managed offering doesn't support:

- **Input sources:** the Files API, and URL sources for images and documents.
- **Server-side tools:** code execution, web fetch, and advisor.
- **Agent infrastructure:** Agent Skills, the MCP connector, and programmatic tool calling.
- **Claude Managed Agents.**
- **API endpoints:** the Message Batches API, Models API, Admin API, Compliance API, and Usage and Cost API.
- **Server-side fallback:** the `fallbacks` parameter.

The assistant's core features pass, since the Messages API, prompt caching, citations, and structured outputs are all supported. Two planned additions do not. One would pass PDFs by URL, and the other would process a nightly queue with the Message Batches API. Neither is available on Claude Models on Google Cloud (Google managed), so the developer marks both for redesign.